Purpose, audience, information and design are what to think through before asking Claude for a presentation. Tell Claude why the deck exists and who its readers are. For content, attach your memo or meeting notes, or point to the project or connected tool where they live. For the look, name your design system or attach an earlier deck you liked. Each piece of context improves the deck that Claude Slides builds.